**One prompt, three versions: evolving a command-line script with the Anthropic TypeScript SDK**

A small script asks `claude-opus-5-6` for a poem through the Claude API. Its requirements change twice, and the call changes with them.

**Version 1 waits for the full reply.** A plain `create()` call resolves to a message whose `content` is a list of blocks, so the script prints only the text blocks. The `usage` property then gives exact `input_tokens` and `output_tokens` counts.

```typescript
const client = new Anthropic();

const message = await client.messages.create({
  max_tokens: 1024,
  messages: [{ role: "user", content: "Write a poem about rain." }],
  model: "claude-opus-5-6"
});
for (const block of message.content) {
  if (block.type === "text") {
    console.log(block.text);
  }
}
console.log(message.usage);
```

**Version 2 watches raw events.** Adding `stream: true` makes the same method deliver Server-Sent Events (SSE), each with a `type`. A `break` or `stream.controller.abort()` cancels the stream.

```typescript
const stream = await client.messages.create({
  max_tokens: 1024,
  messages: [{ role: "user", content: "Write a poem about rain." }],
  model: "claude-opus-5-6",
  stream: true
});
for await (const messageStreamEvent of stream) {
  console.log(messageStreamEvent.type);
}
```

This form is the lighter one on memory because the SDK hands over events without building a final message.

**Version 3 needs live text and the finished message.** The helper `client.messages.stream(...)` contributes event handlers and accumulation, which means it collects the events into a message for you.

```typescript
const stream = client.messages
  .stream({
    model: "claude-opus-5-6",
    max_tokens: 1024,
    messages: [{ role: "user", content: "Write a poem about rain." }]
  })
  .on("text", (text) => {
    console.log(text);
  });
const message = await stream.finalMessage();
```

In version 2 the `await` precedes `create()`, while in version 3 it precedes `finalMessage()`.